**Telling apart two model-switch rejections in Claude Code**

The text of a refused model switch reveals what blocked it. `Model '<name>' is not available. Your organization restricts model selection.` points to managed settings, which exclude models through an `availableModels` allowlist or a `deniedModels` list. `Model '<name>' is restricted by your organization's settings. Run /model to choose a different model.` points to an admin having disabled the model in the claude.ai admin console. Neither rejection changes the session, which stays on the model it already had. Both are Claude Code's responses to `/model <name>` for a restricted model.